**Returning a tool result to both the model and applications (MCP, Ruby)**

A tool on a Model Context Protocol (MCP) server has two audiences for its result: the language model, which reads text, and applications, which work with JSON directly. The MCP Ruby SDK serves both in one return value. Readable text goes in the first argument, called `content`, and the same data, shaped to fit the tool's declared output schema, goes in `structured_content`. Both are passed to `MCP::Tool::Response.new`, as the weather tutorial's `get_forecast` tool shows:

```ruby
MCP::Tool::Response.new(
  [{ type: "text", text: text }],
  structured_content: forecast
)
```